The `admin` profile named in this sign-in becomes the active profile of Claude's `ant` CLI, the one that commands use when they name no profile:

```bash
ant auth login --profile admin --admin
```

The change isn't limited to the shell where you typed the command, since your other shells use the same active profile. Until you switch back, any client in them that relies on the active profile, the `ant` CLI for one, can run as an admin.